**Secret's saved in the repo. Which workflow input takes it in the Claude Code GitHub Action?**

Use the input that matches the kind of credential you stored. The Claude Code GitHub Action has a separate input for each of its two secret types. A Claude API key, kept in the `ANTHROPIC_API_KEY` secret, goes to the `anthropic_api_key` input. An OAuth token for a Claude subscription, kept in the `CLAUDE_CODE_OAUTH_TOKEN` secret, goes to the `claude_code_oauth_token` input. For the OAuth token, the line in the workflow file looks like this:

```yaml
claude_code_oauth_token: ${{ secrets.CLAUDE_CODE_OAUTH_TOKEN }}
```